Container reuse, in the Claude API's code execution tool, means passing an earlier response's container ID back so that a new request runs in the same sandbox. It lets you recover a file that was never returned. When Claude writes a file outside `$OUTPUT_DIR`, the directory whose top-level files are captured after each Bash command, that file still exists in the container. Reuse the container and ask Claude to copy the file into `$OUTPUT_DIR`. The container must not have expired, because an expired one can't be reused.